**Does a script outrank a person?**

Three people at a regional newspaper adjust how Claude answers in the sports desk's Slack channel. An editor works in Slack, an admin works in claude.ai, and a developer runs a script. The developer assumed that the script's value would take priority, yet the channel shows the editor's wording.

Claude Tag, which is Claude working as a teammate in Slack, accepts changes from all three places: the Claude Tag API (beta, for Claude Enterprise organizations only), claude.ai, and Slack. None of them ranks above the others. When the same setting is changed more than once, the later change wins, wherever it came from.

The editor's wording stuck because she saved it after the script ran. If the script sets that value again, the script becomes the later change and replaces hers. To stop most manual changes, the organization can use Claude Tag read-only mode.